After an afternoon writing detailed instructions for formatting grant reports, a nonprofit fundraiser reaches the two short fields at the top of the file and is tempted to type "helps with reports" and move on.

Those fields deserve care. According to the skill-creator guide in the plugin-dev plugin (anthropics/claude-plugins-official), the `name` and `description` in the YAML frontmatter of a skill's `SKILL.md` file determine when Claude will use the skill. The guide therefore advises being specific about what the skill does and when to use it. It also asks for the third person: "This skill should be used when..." instead of "Use this skill when...".

A description for the fundraiser that follows both pieces of advice could read:

```
---
name: grant-reports
description: Formats grant reports. This skill should be used when users want to draft or format a report for a funder.
---
```